Twenty percent of hematology oncology physician documentation time was falling between 6 PM and 6 AM, and chart preparation and intake were taking physicians an extra two to three hours a night once their full day of patient care was over. These figures describe Banner Health, a nonprofit US health system. They appear in Anthropic's case study of Banner, which attributes provider burnout there to an administrative load that was heavy and still growing.